**Q: One of my subagents reads about three thousand tokens per call. I'm guessing that's too little to justify a separate context under the single-agent-loop-kit audit?**

Your guess matches the kit's rough guide. In the audit of Anthropic's single-agent-loop-kit, the context test asks whether a subagent reads far more than the main agent needs afterwards, such as logs, long documents or big search results. Tens of thousands of tokens per call qualifies, and a few thousand does not.

Even for a heavy reader, the audit asks first whether the tool could simply return less by filtering, searching or paginating. If it could, the better plan is often `fold`, moving the work into the main agent with a better tool. That choice is put to the agent's owner as an open question.